**One helper builds all my Managed Agents stream URLs by appending `/events/stream` to a base path. Sessions connect, threads 404. Why?**

The two levels use different suffixes in Claude Managed Agents. `/events/stream` exists only at session level, while a thread's stream ends in plain `/stream`:

```
GET /v1/sessions/{id}/events/stream              (session)
GET /v1/sessions/{sid}/threads/{tid}/stream      (thread)
```

Your helper produces `/threads/{tid}/events/stream`, a path that does not exist, hence the 404. Give threads their own URL builder.

If the 404 survives that fix, check the IDs, because a wrong ID on a stream URL also returns a 404. Also confirm that the request carries the managed-agents beta header, since the thread endpoints are beta-gated and don't exist without it.